No exception was thrown and no request failed, yet the weekly governance report at a solar panel installer now has several empty columns. The only change was a newer Anthropic SDK release.

Newer SDK and `ant` CLI releases send API version `2026-10-21` by default. On that version, several Admin API and Claude Enterprise responses no longer include their old fields, and no error says so. The code has to read the new ones:

- RBAC groups: `roles` is now `role_ids`.
- RBAC group members: `group_id` is now `rbac_group_id`.
- RBAC roles: `name` is now `display_name`.
- Rate limits: `group_type` is now `group.type`.
- API keys: `workspace_id` is now `scope`, with different values.
- Claude Enterprise Analytics: `actor.email` is now `actor.email_address` in per-user usage and cost reports, and `summaries` is now `data` in activity summaries.